Splitting one setup script into three pipeline stages raised a question for a bike-share support team: after the first stage tells Claude Platform about their cloud encryption key, what value must be handed to the later stages?

The answer is the external key ID. Creating the external key for a customer-managed encryption key (CMEK) through the Admin API returns an object like this:

```json
{
  "type": "external_key",
  "id": "ekey_<id>",
  "display_name": "<friendly-name>"
}
```

The `id`, in the form `ekey_<id>`, is needed by both remaining calls. In the Python SDK, where `external_key` is the result of the create call:

```python
client.organization.external_keys.validate(external_key.id)
client.organization.workspaces.update("<workspace-id>", external_key_id=external_key.id)
```

The second call attaches the key and can't be undone. This flow covers Claude Platform; Claude Enterprise, Claude Platform on AWS, and Claude Models on Google Cloud (Anthropic managed) have their own CMEK setup steps.